Error responses from the Claude API have their own shaping flags in the `ant` CLI. To select a field such as `error.message` from a failed request's response, use `--transform-error`, which behaves like `--transform`. To control the format of that response, use `--format-error`, which behaves like `--format`. Seeing the complete error body despite a transform is expected when the `--transform-error` expression finds no match, since the CLI then prints everything in the body.